Crossword constructors chat with a puzzle-building helper for hours, and filling the last corner of a grid calls for deeper reasoning than brainstorming clues. The helper changes a request-wide setting for that turn, and most of the long history gets billed as new.

On the Claude Messages API, the setting is effort, and it can change at the top level of a request or per message. With prompt caching on, the per-message form is the one to use. Anthropic compared them on October 20, 2026, on Claude Fable 5.1, Claude Opus 5.5, Claude Sonnet 5.5, and Claude Haiku 5.5, with adaptive thinking, no tools, and the 5-minute cache. On a conversation of about 101,000 tokens, the per-message change read all of them from the cache and wrote none. The top-level change read only the 20,000-token system prompt and wrote the other 81,000 tokens.